**`/fast` in Claude Code gives `Fast mode is currently unavailable`. Gateway-issued key in `ANTHROPIC_API_KEY`. Fix?**

Set this variable:

```bash
export CLAUDE_CODE_SKIP_FAST_MODE_NETWORK_ERRORS=1
```

The message comes from the combination you have. When `ANTHROPIC_BASE_URL` points at your organization's LLM gateway (its proxy in front of the model provider) and the value in `ANTHROPIC_API_KEY` doesn't have the format of an Anthropic API key, Claude Code never sends the request that checks whether fast mode is available. It can rely on a cached result from an earlier successful check, but with none cached it concludes that fast mode is unavailable and `/fast` prints that error.